`BetaBrowserNavigateResult` is what the `navigate` member of a Python driver for Claude's beta browser toolset returns, filled with the page's `url`, `status`, and `title`. Anthropic's example gets the page from `backend`, your wrapper around a browser automation library:

```python
def navigate(
    self, context: BetaToolsetCallContext, input: BetaBrowserNavigateInput
) -> BetaBrowserNavigateResult:
    page = self.backend.goto(input.url, input.tab_id)
    return BetaBrowserNavigateResult(
        url=page.url, status=page.status, title=page.title
    )
```

`goto` has to handle more than addresses, because `input.url` can be `"back"`, `"forward"`, `"reload"`, or a URL that your URL policy allowed.